Rosa, a tenant administrator for her agency's Claude for Government deployment, has two requests on her desk. The legal team needs room for more people, and the budget office worries that one organization could use up the shared funds.

These are handled on two different pages of the tenant admin portal. A billing account funds organizations and has a pool of seats. On the Seats page, Rosa distributes the seats in each billing account's pool to the organizations that account funds, which is how the legal team gets more. On the Billing page, she sees each billing account's balance and sets spend caps that limit how much each organization can draw from it, which addresses the budget office's worry. The Billing tab appears in the navigation only when it is available to the tenant.